**Four SDK forms of the session resources `list` method**

The `list` method on session resources returns what is attached to a Claude Managed Agents (beta) session, such as GitHub repositories. It corresponds to `GET /v1/sessions/{session_id}/resources`, and its spelling depends on the SDK language:

- Java and Rust: `client.beta().sessions().resources().list()`
- PHP: `$client->beta->sessions->resources->list()`
- C# and Go: `client.Beta.Sessions.Resources.List()`
- Python, TypeScript and Ruby: `client.beta.sessions.resources.list()`